Development, Staging and Production workspaces on Claude Platform each carry limits that match their purpose. Development is for testing and experimentation and runs with lower rate limits. Staging is for pre-production testing and uses production-like limits. Production serves live traffic with full rate limits and monitoring. Workspace limits can hold a workspace below the organization's limits but cannot raise them, and organization-wide limits always apply.